**Timeout hits and nothing is done: does `take_finished` cancel my jobs?**

*I'm studying the `take_finished(seconds)` helper in Anthropic's Python async tool loop for Claude. I assumed a timeout kills whatever is left.*

It doesn't: unfinished calls keep running and stay tracked. The helper blocks until one running call completes or `seconds` pass, then looks at each future:

```python
futures.wait(running.values(), timeout=seconds, return_when=futures.FIRST_COMPLETED)
for tool_use_id, future in list(running.items()):
    if not future.done():
        continue
    del running[tool_use_id]
    package = packages.pop(tool_use_id)
```

`running` maps each `tool_use_id` to its future, and `packages` maps it to a package name. Every future that is done gets removed from both dicts and produces a `tool_result`, so several results can come back together. If none finished before the timeout, the returned list is empty.